An administrator of a third-party (3P) Claude Desktop deployment decides which sites the built-in browser and preview panes present a client certificate to. That list can come only from machine-wide device management, and it goes in `builtinBrowserClientCertificateHosts`, a setting that arrived with v5.11492.0 on 2026-11-12. If a proxy requests a certificate for every site, enter `*`. Timing matters in two cases: Linux devices, and Windows policies that would hold no other key, should get the setting only once the update is installed.